At a large logistics company, the head of IT is asked by finance how much different departments actually use their AI tools. Before rolling anything out further, he wants controls for administrators and a way to see usage and activity.

Claude Cowork, Anthropic's product for delegating multi-step work to Claude, is included in the Enterprise plan, so it needs no separate purchase there. Enterprise makes four things available: admin controls, usage analytics, the Analytics API, and OpenTelemetry observability. Usage analytics and the Analytics API address the question of how much Cowork is used. OpenTelemetry is the route by which Cowork activity streams to an organization's SIEM, its security monitoring system. Admins can also set access by team, manage spend limits, and control tool permissions by department. Usage limits apply to the plan.